# Twinkle Hub: One Interface for Official Open Data

Twinkle Hub is a plugin listed in the Claude marketplace on claude.com. It places government and parliamentary open data in a single queryable interface. Open data here means public records released by official bodies, and the listing's headline categories are legislation, court rulings, parliamentary records and procurement.

Seven jurisdictions are included: the United States, the United Kingdom, Taiwan, Hong Kong, South Korea, Japan and Singapore.

## The problem it addresses

The listing describes public records as "scattered across hundreds of agencies in inconsistent formats, often only as bulk downloads." A bulk download delivers a large body of data at once instead of answering a single question. Twinkle Hub says it performs three steps on these records. It fetches them, it normalises them (brings differing formats into a common one), and it indexes them. The result sits behind one consistent interface.

## The tools

Three tools are exposed by Twinkle Hub:

- `discover_tools`
- `execute_tool`
- `inspect_tool`

## Its standing

Although the records come from governments and parliaments, Twinkle Hub is not a government service. It is independent, and its listing sets out which text prevails: "For anything with legal effect, the originating agency's published document governs." A statute or ruling found through Twinkle Hub therefore yields to the version published by the agency that issued it whenever legal effect is at stake.